**Decision guide: will the Claude API code execution tool add charges?**

Code execution has two pricing cases, and the tools in the request decide which one applies.

**Does the request include web search or web fetch?** If it includes `web_search_20260209` (or later) or `web_fetch_20260209` (or later), code execution is free. Its calls add nothing beyond standard input and output token costs. Web search still has its own usage-based charge per search performed, as server-side tools can. Client-side tools, in contrast, are priced like any other Claude API request.

**If neither tool is present, how much execution time will be used?** Code execution is then billed by execution time, which is tracked separately from token usage. The terms are:

- A minimum execution time of 5 minutes.
- 1,550 free hours per month for each organization.
- $0.05 USD per hour, per container, beyond those 1,550 hours.

An organization that uses 1,750 container hours in a month is 200 hours over the allowance and pays 200 × $0.05 = $10 USD, plus tokens.

**Does a time-billed request include files?** Execution time is then billed even if the code execution tool is never called, because files are preloaded onto the container.

**How can usage be checked?** The response reports it in the `usage` object, under `server_tool_use`:

```json
{
  "usage": {
    "input_tokens": 105,
    "output_tokens": 239,
    "server_tool_use": {
      "code_execution_requests": 1
    }
  }
}
```

The `code_execution_requests` field sits alongside the input and output token counts for the request.